Why would a tool left on automatic permissions in Claude Managed Agents still come back for approval? Under `{ type: 'auto' }` the server evaluates the call, and when it reaches no determination the decision goes to the client. That is one of two routes to the same outcome; the other is configuring the tool with `permission_policy: { type: 'always_ask' }`. In both cases the call is said to evaluate to `ask`.